Claude Desktop on third-party (3P), the deployment mode that sends inference to a provider you configure, is centrally managed. Its configuration reaches devices through one of three delivery models: the Enterprise Admin Console, your existing mobile device management (MDM) tooling (Jamf, Intune, Workspace ONE, Group Policy), or a bootstrap server. One provider narrows the choice: if your inference provider is the Claude API, use MDM or a bootstrap server.